Filing deadlines, organized by entity and state, can be kept in a YAML compliance calendar that takes in CT Corp reports, runs a health audit and exports CSV. The calendar is managed through init, report, update, audit and export operations. In Anthropic's Corporate Counsel Plugin this tracker belongs to the Entity Management module, and the command that runs it is:

```
/corporate-legal:entity-compliance
```